Tightening network egress permissions won't stop Claude Cowork from searching the web or from opening sites in a member's own Chrome, because those permissions cover neither feature. An owner who wants them disabled uses two other controls: **Organization settings > Capabilities** for web search, and **Organization settings** for Claude in Chrome. Both controls are available to Team and Enterprise organizations whose members see Chat and Cowork as separate options.